One CA file goes to the Claude Console and the other stays with the operator when an MCP tunnel (Claude Platform research preview) is deployed by Helm without programmatic access. Registration in the Console uses the certificate, `data/ca.crt`. Durable, secure storage is for the key, because the next server certificate has to be signed with it when renewal comes. That key is `data/ca.key`.